Over several months, Amara collected a deploy skill, a reviewer agent and a lint hook in one project's `.claude/` directory. She now wants the same setup in three other projects and assumes she will have to write it all again in some new format.

A Claude Code plugin fits this need. It is a directory of skills, agents, hooks and MCP servers, plus a `plugin.json` manifest, that Claude Code loads as one unit and that can be installed in several projects. Skills, agents or hooks under `.claude/` move into it without rewriting.

Amara runs the conversion commands from the project root, the directory that contains `.claude/`, because the `cp` paths are relative to it:

```bash
mkdir -p my-plugin/.claude-plugin
cp -r .claude/skills my-plugin/
```

The location isn't permanent. She can move the plugin anywhere afterwards.